A paid plan does not by itself bring a record of Anthropic staff viewing content. Claude Pro, Max and Ultra are excluded along with Claude Free, as consumer products. The exclusion also reaches workplace products: Cowork, Claude in Chrome, Claude for Work and claude.ai Enterprise seats. The record in question is Access Transparency, which applies to eligible prompt and response content sent through the Claude Messages API or Claude Code sessions and is delivered through the Compliance API.